**Q: If I run one of the `uplifting-biomolecular-modeling` kits without picking a mode, I believe I usually get the quick version whose numbers can differ slightly from stock. True?**

True. With no mode named, most kits in Anthropic's release of accelerated builds run `fast`. Each kit runs its tool in a named mode:

- `off` is the unmodified tool.
- `exact` gives the same outputs, faster.
- `fast` is faster still, with small documented numeric differences.
- `big` uses the least GPU memory, for inputs the other modes cannot hold.

Not every kit has all four. Anthropic's Binder Gauntlet guide says to use the same mode for the controls (known binders and non-binders) and the candidate designs, and to record that mode in `TOOLS.md`, the file describing your tool setup.